**Q: Can I leave network settings off my Claude Managed Agents environment and take whatever the API gives me?**

Set `networking` explicitly on the environment (the sandbox config) and don't depend on the API default. The preferred choice is `limited`, opened only as far as the job requires:

- `allowed_hosts` for the specific hosts the agent must reach
- `allow_package_managers: true` if it installs packages
- `allow_mcp_servers: true` if it declares MCP servers, unless you list every server domain in `allowed_hosts`

The other choice, `unrestricted`, is meant for one situation: the agent must reach hosts that you can't list in advance. If you can name the destinations while designing the agent, choose `limited` and name them.